Unattended running is allowed for just one chain in Claude for Manufacturing, the Anthropic plugin, and the reason lies in approval gates, where a skill pauses for a person's say-so before changing anything. Every chain but one has such a gate. The exception only reads and produces a page, writing to no system of record. That exception is Chain 3, which produces the morning report, and the scheduling document rules out ever scheduling any of the other chains in the build.